A wedding-planning app tests three models side by side: Claude Fable 5.1, Claude Opus 5.5 and Claude Fable 5.2. All three get vendor-search tools through the Claude API's MCP connector, and the MCP server's tool list shifts between requests as seasonal vendors come and go. Only the Fable 5.2 arm has trouble keeping its earlier reasoning.

The cause is preserved thinking. A replayed `thinking` block is checked against the conversation that came before it, and a change to that conversation is an edit. With the MCP connector, a tool list that changes between requests is an edit for Claude Fable 5.2 thinking blocks. It is not an edit for Claude Fable 5.1 or Claude Opus 5.5 blocks, which is why those two arms look healthy. The team should pin the server's tool list where pinning is supported, or test the integration.